**Choosing between two candidate review prompts**

A team has two drafts for its Claude Sonnet 5 code reviewer: one asks for every issue, and the other sets a concrete reporting threshold. To learn whether either draft is an improvement, the team can take a portion of its evals or test cases and iterate on the prompts against it. The gains to confirm are in recall, the proportion of real bugs that get reported, or in F1 score, which balances recall with precision.